At least one specific number, date, product name or initiative name from the tear sheet has to appear in every suggested meeting question. "How are you thinking about AI?" has none and could be asked of any company in the sector. The contrasting example in the S&P Global plugin's tear-sheet skill cites "$1B in AI investment since 2018 and 20% adoption of the iLEVEL auto-ingestion feature", which the skill says demonstrates preparation. The Sales / Business Development template calls this check the validation test for Conversation Starters.